The Clinical Trials Connector is a connector for Claude that gives Claude access to data from ClinicalTrials.gov. In the Claude marketplace on claude.com it is listed under the short name "Clinical Trials", with the one-line description "Access ClinicalTrials.gov data". The listing includes an "Add to Claude" link, which opens in a new tab.